**Changing a telemetry destination from AWS or Google Cloud**

An organization that reaches Claude through a cloud route can still edit where its OpenTelemetry spans are delivered. On Claude Platform on AWS, the request is signed with AWS SigV4 credentials and sent to a regional `api.aws` hostname. On Google Cloud (Anthropic managed), it carries an Application Default Credentials access token and goes to `claude.googleapis.com`. Base URL and credentials differ between these routes and the direct Claude API, but all of them lead to one operation: Update a Telemetry Destination, whose path is `POST /v1/organizations/telemetry_destinations/{destination_id}`.